**Q: Pricier means better, right? I was going to put `claude-fable-5-2` everywhere in our Claude API integration and not think about it again.**

A: That would double your price for work that doesn't call for it. Claude Fable 5.2 (`claude-fable-5-2`) costs 2x what Claude Opus 5.6 costs, and it is positioned as the step up for the hardest long-running agentic and research tasks. The recommended default on the Claude API is Claude Opus 5.6, model ID `claude-opus-5-6`. It covers most work, and that includes complex agentic coding, so a demanding coding agent is not by itself a reason to leave Opus 5.6. Set `claude-opus-5-6` as your baseline and reserve Fable 5.2 for the long, difficult agent or research jobs. Both models require 30-day data retention, though some organizations qualify for zero data retention instead.